**Giving teams different Claude Code policies**

When two teams need different enforced settings in Claude Code, the method depends on how policy is delivered. If groups are defined in an identity provider, a self-hosted Claude apps gateway serves managed settings by IdP group. Organizations on an Enterprise plan can assign a separate configuration to each group through server-managed settings. With `managed-settings.json` or an MDM profile, all recipients get a single policy, so each team must receive its own file or profile.